# Troubleshooting Claude Tag document reviews in Slack

Claude Tag reviews documents from a tool connected to a Slack channel when someone mentions `@Claude` there. The entries below cover common problems with those reviews.

**A document is missing from the results.** Claude's reach inside a connected tool is limited to what the connected account can see. The connected account is the account through which the channel reaches that tool. Ask an admin to share the missing document with that account.

**You aren't sure the channel is connected to the right tool.** Ask Claude directly, in the channel where the review belongs:

```text
@Claude what can you access from this channel?
```

When the connection you need is absent from the answer, an admin is the person who can add it.

**You want a comparison with a past review and aren't sure Claude will find the right one.** State the timeframe. To look back, Claude lists the earlier sessions in this channel and reads them, so a phrase such as "last month" tells it which review you mean. A request for a revised vendor agreement looks like this:

```text
@Claude review the updated vendor agreement against the checklist, then compare with what the review in this channel found last month and post what changed.
```

**A finding looks doubtful.** Stay in the thread where the finding was posted and ask Claude to show its work. This applies beyond the findings that look wrong: read every review before acting on it, and give it more attention the more is riding on the result.